Before anything else is coded for the Canopy project management app, the agent has to produce its request and response schemas. That first step, called Phase 1, covers seven Zod files under `shared/src/schemas/`: `common.ts`, `project.ts`, `issue.ts`, `sprint.ts`, `board.ts`, `comment.ts` and `search.ts`. Their contents are supplied with the instruction "Write these EXACT schemas in shared/src/schemas/." The document that sets this order and spells out the code is the Canopy build plan, `prompts/canopy/BUILD_PLAN.md`, kept in Anthropic's now archived GitHub repository `riv2025-long-horizon-coding-agent-demo`.